Everything works in an online shop's returns bot until the fourth turn, when a new code path turns on a backup model for angry customers. That request fails with a 400 error and the code `thread_fingerprint_mismatch`.

The bot uses message threads, the beta (header `message-threads-2026-08-12`) in which a create request stores the conversation and continue requests send only new messages. The backup comes from server-side fallback, set through `fallbacks`, which is available with threads on the Claude API.

Whether a thread uses `fallbacks` is settled when the thread is created: send it on every request of the thread or on none. A continue request that adds it, or drops it, gets this 400 error. The fix is to include `fallbacks` in the create request and in each continue request. Its value can still change from one request to the next.